Someone on a game studio's team removed the narrative agent's note describing a character's backstory. The developer assumes that the note's edit history vanished with it and that nobody can now work out what happened.

The history outlives the note. In Claude Managed Agents memory stores (beta), where agents keep notes called memories across sessions, every change creates an immutable memory version. Those versions are owned by the store rather than by the memory they describe. Removing a memory leaves its versions in place, so the audit trail extends to deleted memories too. The developer can list the history with the Python SDK, using the store object `store` and the removed memory's ID from `mem`:

```python
versions = client.beta.memory_stores.memory_versions.list(
    store.id,
    memory_id=mem.id,
)
```

Retention still applies: versions are kept for 30 days after being written and might be deleted after that.